**What happens if the admin does nothing**

A school district's technology director has no time to review tool settings this term. She wants to know how Claude will handle sending mail and Teams posts if she leaves everything alone.

On Team and Enterprise plans, Claude's Microsoft 365 connector limits 11 email-sending, calendar, automatic-reply and Teams messaging tools in organizations that first added it by November 9, 2026. For each one an admin hasn't set to Always allow (use without asking), users must approve every use until the limit is removed on or after December 9, 2026. Any tool she hasn't set by then changes to Always ask, unless the whole connector is set to Blocked.

Organizations that have enabled HIPAA aren't part of these changes to default blocks and limits. They get no notice, and neither setting Always allow nor adding the connector for the first time ends the limit.